What does a given status, action message, warning code or credit-stop code mean in Infor M3? Single questions of this kind, and single M3 actions, can come from a user in any role. In the Infor Industry AI for Claude plugin they are answered by m3-foundation, the component that also gets new users started with Infor Industry AI.